`mcp__claude_ai_Apollo_MCP__apollo_people_match` is the tool that the Apollo plugin's enrich-lead skill uses to enrich a person, in Step 2 of its workflow. The skill attaches a credit warning to this step: "Tell the user enrichment consumes 1 Apollo credit before calling." Claude is therefore instructed to state the cost first and make the call afterward.